Claude Tag, Claude Design, and Claude Science are Claude products separate from Claude Code and Cowork, and Anthropic's Business Associate Agreement (BAA) covers none of them. In a Claude Enterprise organization with the HIPAA configuration applied, Claude Tag, which works in Slack, is not available, and no setting turns it on. Claude Design (claude.ai/design) and Claude Science, which is in beta, are off until an Owner enables them in Organization settings. Once enabled, they are still not covered, so protected health information (PHI) must stay out.